**Board meeting coming up. Can Claude make slides from the impact report it wrote?**

Yes, Claude can convert the impact report into a PowerPoint presentation as a follow-up in the same conversation. Tell it the length, the occasion and the style you want. This prompt asks for a 10-slide board deck:

"Convert this report into a 10-slide PowerPoint presentation for our board meeting. Lead with impact, use visuals heavily, keep text minimal. Include the key data points but focus on story and achievement."

The prompt steers Claude toward slides that open with results, rely on visuals over paragraphs, and keep the key data points while concentrating on what the program accomplished.